Pairing the end of a phase with its start in a Claude Managed Agents (beta) dynamic workflow run should not depend on position. Phases run one at a time and in list order today, but the API doesn't promise that behavior. The reliable link is `phase_started_id`, a field on the `workflow_run.phase_ended` event, where it sits beside `workflow_run_id` and `workflow_run_phase_id`.